**Copying the whole sample when only part applies**

A brewery's developer is adding a forward proxy to the Helm values of an MCP tunnel for Claude Enterprise. A colleague's file includes a `networkPolicy` block, and she is unsure whether to copy it.

She should leave `networkPolicy` out unless she uses the chart's egress policy, which governs the stack's outbound connections. If she does use it, she lists her own MCP servers under `mcpServers`, by labels and namespace or by address range:

```yaml
networkPolicy:
  egress:
    enabled: true
    mcpServers:
      - {labels: {app: docs-mcp}, namespace: docs, port: 8080}
      - {cidr: 10.0.12.7/32, port: 9000}
```

The list must include servers in the Helm release's own namespace. A default rule allows pods there, and the first `mcpServers` entry ends that rule. The policy must also allow the forward proxy: through `anthropic` on a new install, or through a `mcpServers` entry on a running stack.